**A colleague told me Fountain's Claude agents staffed a whole fulfillment center in a single day. Is that right?**

The reported figure is under 72 hours, so "a single day" goes beyond what was claimed. According to Anthropic's case study on Fountain, a frontline workforce management platform, one major logistics customer used Fountain's Claude-powered agents to fully staff a new fulfillment center in under 72 hours. That same task had previously taken over a week. The result describes one customer, which Anthropic's case study identifies only as a major logistics customer.